Who provides the isolated environment where Claude's requested shell commands run? With the Claude API's bash tool, the developer does. A container or a virtual machine can serve as the sandbox, but it has to be hosted on the developer's side, since Anthropic supplies none. The rule covers client-side tools generally, the category in which Claude returns a `tool_use` block and application code does the work. Both the bash tool and the text editor tool belong to that category.